A ceramicist sells her work online with Hostinger, and her nephew handles the technical side using Claude Code. Most of his chores have little to do with code: looking after the shop, the business email addresses, the newsletter list and what the account is subscribed to. He asks whether those can be handled through Claude as well.

The Hostinger Connector plugin covers them. Through Hostinger's remote MCP server, it lets Claude manage mailboxes, online stores, email marketing contacts, subscriptions and orders. These match service areas the plugin lists: Email, Ecommerce, Email Marketing, and Subscriptions & Payments. The nephew has no commands to learn; he describes what he wants done, and Claude picks the right tool for it.